**We stream every Claude API call and keep the conversation history ourselves. Do reasoning blocks fit that design in both directions?**

They do. The thinking and redacted thinking blocks in a Claude API response can be streamed, and your application can send them back to the API.

On the way out, the usage breakdown `output_tokens_details` arrives only in the final `message_delta` event of the stream. It sits inside `usage`:

```json
{
  "usage": {
    "input_tokens": 64,
    "output_tokens": 505,
    "output_tokens_details": {
      "thinking_tokens": 163
    }
  }
}
```

On the way back, thinking blocks from earlier turns that stay in the context are billed as input tokens, while a block that the API strips or drops isn't billed.